Eval cases for a Claude Code plugin sometimes need to read files under another folder, and naming `Read`, `Glob`, or `Grep` by itself does not open up all paths on the machine. The way to pre-approve such a folder in `claude plugin eval` (v2.1.269 or later) is a `Read` rule that starts with `//`. For `C:\data` on native Windows:

```bash
claude plugin eval . --allow-tools "Read(//c/data/**)"
```

For `/data`, the grant is `--allow-tools "Read(//data/**)"`.